**Piped input and plugin commands under Claude Code organization policy**

Piping or redirecting input cuts a command off from the keyboard on Windows; on macOS and Linux that happens only if `/dev/tty` can't be opened either. Redirect or pipe the output as well, and the run is non-interactive. When output still reaches a terminal and Claude Code doesn't wait for the startup fetch, server-managed settings that need approval go unapplied until the next terminal run of `claude` shows the dialog. Cached settings let the command proceed on the last-approved ones, while lacking them makes plugin or marketplace changes end in an error. This describes `claude plugin` commands.